Copying a value out of Claude's authorization request into your own request to `auth.claude.com` is not allowed when a person signs up with Claude from your connector (a beta feature). Build yours from your own parts instead. The redirect URI points back to your authorization server. The random value that you generated when saving Claude's request does two jobs: the `nonce` and code verifier are stored under it, and it travels as `state`. The request assembled this way is called your sign-in request.